**Q: Need working code: render people already on camera after a late join, Zoom Video SDK for Web.**

Existing videos don't render on their own after a mid-session join. The pattern in the partner-built Zoom plugin's Video SDK Web reference waits about 500 ms after joining, then loops over all users. It attaches video only where `user.bVideoOn` (video enabled) is true and skips yourself by comparing against `client.getCurrentUserInfo().userId`. Each element goes into that user's container:

```javascript
import { VideoQuality } from '@zoom/videosdk';

const renderExistingVideos = async () => {
  await new Promise(resolve => setTimeout(resolve, 500));

  const stream = client.getMediaStream();
  const users = client.getAllUser();
  const currentUserId = client.getCurrentUserInfo().userId;

  for (const user of users) {
    if (user.bVideoOn && user.userId !== currentUserId) {
      const element = await stream.attachVideo(user.userId, VideoQuality.Video_360P);
      document.getElementById(`video-${user.userId}`).appendChild(element);
    }
  }
};
```